**Cases a multiagent event handler should cover**

A developer writing a handler for multiagent activity in Claude Managed Agents (beta) has six situations to plan for. A thread can be created, start activity, wait for input or terminate, and the primary agent can send a message to a subagent or receive one. In that order, the event types are `session.thread_created`, `session.thread_status_running`, `session.thread_status_idle`, `session.thread_status_terminated`, `agent.thread_message_sent` and `agent.thread_message_received`. All six arrive on the primary thread, which a client reads at `/v1/sessions/{session_id}/events/stream`.